**My guess is that Circleback exists because teams weren't writing meeting notes at all. Is that the gap its founders saw?**

Not quite. According to Anthropic's case study on Circleback, teams were producing meeting documents, but they created them in isolation, disconnected from one another. That made it nearly impossible to connect related work or to build on earlier conversations. The problem was fragmentation rather than a total absence of notes. When AI models emerged, founders Kevin Jacyna and Ali Haghani saw an opportunity to transform those scattered conversations into structured, actionable organizational knowledge. Circleback, their meeting intelligence platform built on Claude, came out of that idea.